The merge that `agents.update()` applies to a stored `multiagent_20261001` block in Claude Managed Agents (beta) reads each key in one of three ways. An omitted key keeps the value already stored. A key sent as `null` goes back to its default, along with every key inside it. A `predefined_agents` list, such as the one under `workflows` naming agents that dynamic workflow runs can use, replaces the stored list instead of being merged with it. This request resets `workflows` and all its nested keys, and leaves the other members as stored:

```json
{"multiagent": {"type": "multiagent_20261001", "workflows": null}}
```